**`error.details.error_code`**

`error.details.error_code` is the field of the response body that holds the endpoint-specific error code when the Claude API's Approve Spend Limit Increase Request endpoint fails with such an error. This endpoint approves a member's pending request to raise a per-user spend limit. The code sits three levels deep: inside `error`, then `details`, then `error_code`. For this endpoint the defined value is `sandbox_egress_restricted`, which is paired with HTTP status 403.